**Recognizing a successful federation rule update**

A script that edits a workload identity federation rule through the Claude API can recognize success by an HTTP 200 status whose JSON body describes the rule. That body is a `FederationRule` object, and the call that produces it is Update Federation Rule, `POST /v1/organizations/federation_rules/{federation_rule_id}`. Failures use other statuses: updating an archived rule returns 400, and a duplicate `name` returns 409. Authentication must use an `org:admin` OAuth access token, because this endpoint refuses Admin API keys.